An ecologist named Declan edits every message to Claude until it is tidy, and he suspects his real worries get polished out along the way. He wants a short drill that breaks the habit.

The "Try speaking out loud" exercise in the Claude Academy course AI Fluency for Scientists (beta) is a 5-minute lesson built for this. Declan picks a recent work problem, one that his data-sharing rules allow him to discuss, and does not plan what to say. He clicks the microphone button in his course chat, asks Claude to play back what it hears and suggest a way forward, and sets a timer for two minutes. He keeps talking until it goes off, without tidying his thoughts, saying whatever comes to mind: why the problem matters, what he has tried, what worries him. Then he presses Enter and reads the reply.